**Q: I've shipped a few Zoom integrations, but I'm seeing 404s in my Team Chat app. Does it matter whether the 404 hits the bot token call or the channel calls?**

It does, and the fast decision tree in the Zoom plugin's Team Chat runbook (partner-built, in anthropics/knowledge-work-plugins) treats them as separate cases. A 404 on the bot token means you should check the token URL (`/oauth/token`) first and then the proxy path. When all of the channel APIs return 404, the runbook points to a route mismatch between an old UI and new backend routes. For a browser that still calls the old `/api/channel/*` routes, it advises updating the frontend or keeping compatibility routes.